A platform team lead at a retailer wants to measure how long colleagues wait between offering a plugin to the company and getting an answer. His first attempt matched events by author and date, and it paired the wrong ones whenever someone submitted twice in a day.

The Compliance API activity feed supplies a proper join key. In `GET /v1/compliance/activities`, a submission of a skill or plugin to the organization library is recorded as `org_library_submission_created`. Any decision on it, and whether a reviewer made that decision, is recorded as `org_library_submission_resolved` with the same `library_submission_id`.

```http
GET /v1/compliance/activities?activity_types[]=org_library_submission_created&activity_types[]=org_library_submission_resolved
```

He matches on `library_submission_id` and compares the optional `created_at` values. On the resolved record, the ID is optional and may be null. A submission can also have a second accepted record, written when publication completes after the acceptance.